**Is the tool runner a TypeScript-only thing? And am I required to use it now?**

No on both counts. The tool runner is available in beta across the Claude SDKs: TypeScript, Python, Ruby, C#, Go, Java, and PHP. You define each tool once, and the runner handles the whole tool use / tool result loop internally. In TypeScript, each tool is a short definition with a schema written in Zod, a data validation library.

Using it is a choice. You can still run the loop yourself: call the Claude API, watch for `stop_reason: "tool_use"`, execute the requested function, and send back a `tool_result` block until Claude has what it needs. The runner's appeal is that the same scenario takes a fraction of the code.